**Q: My TypeScript Agent SDK job runs overnight with nobody watching. Can I make it refuse anything that would need approval?**

Set `permissionPrompts: 'none'`. This option decides who answers permission prompts, and it requires Claude Code v2.1.259 or later. It accepts two values:

- `'host'`, the default, routes prompts to your `canUseTool` callback or to the MCP tool named in `permissionPromptToolName`.
- `'none'` denies the calls that would have prompted.

```typescript
import { query } from "@anthropic-ai/claude-agent-sdk";

for await (const message of query({
  prompt: "Run the nightly review",
  options: { permissionPrompts: "none" },
})) {
  console.log(message);
}
```

Because the SDK version tracks the bundled Claude Code version, use an SDK release with patch number 259 or later. Keep `'host'` when your application should be the one that decides.